**I pulled our project's data controls through the Claude API, and the `eu` entry under `storage.status` says `not_configured`. Did our bucket get rejected or something? We only set things up for the US so far, so I'm not sure what to make of it.**

Nothing was rejected. In the response of the beta Get Google-Managed Project Data Controls endpoint, which covers Claude on Google Cloud's Agent Platform, a storage status of `not_configured` means that no Cloud Storage bucket is set for that region. Buckets are set separately for each region, so one configured for `us` does not appear under `eu`. A bucket that was set but never passed verification before retries ended would show `failed` instead.